`navigate`, a member tool of Claude Platform's browser use tool, is answered with a `tool_result` that describes the tab it loaded. The application places that description in a `browser_state` content block, which can share the result's `content` array with a text block:

```json
"content": [
  { "type": "text", "text": "Navigated to https://example.com/docs" },
  {
    "type": "browser_state",
    "tabs": [
      {
        "tab_id": "tab-1",
        "title": "Documentation",
        "url": "https://example.com/docs",
        "active": true
      }
    ]
  }
]
```

The tab entry shown lists `tab_id`, `title`, `url`, and `active`.